A founder wants a reassuring line in the privacy policy promising that location data is never shared. His data engineer points out that this data already flows to an analytics vendor.

The policy-monitor skill of the privacy-legal plugin, in the GitHub repository anthropics/claude-for-legal, uses this case in its quality standards for suggested policy language. Drafts should not make commitments the team can't keep: the skill says not to draft "we will never share location data" if the architecture has that data flowing to an analytics vendor. The skill elsewhere treats a policy commitment contradicted by practice as a material misrepresentation if left unchanged.

The same standards say a draft should flag where a broader policy position change might be needed, not just a sentence addition. The founder can expect wording that fits the real data flow, which a lawyer then reviews and approves.